**Q: Didn't the Qualified Health partnership with the UT System come about because UTMB wanted an academic AI experiment?**

No, the University of Texas Medical Branch (UTMB) was looking for more than that. Anthropic's case study says Qualified Health's partnership with the University of Texas System began when Dr. Peter McCaffrey, UTMB's Chief Digital and AI Officer, was expanding his AI leadership role there. The institution needed a partner that could help it move fast and demonstrate real value, not just run interesting experiments. McCaffrey put it this way: "At this stage, we need true examples where AI is deployed in practice and it brings value to care because that is our mandate."